**Worked example: dating features in a 2024 Claude API project**

A developer inherits an application built on Claude Sonnet 3.5 and finds four undated entries in its change log. Release dates for the Claude Platform give the earliest point at which each could have been written.

*"Switched to Claude Sonnet 3.5."* The model became available on June 20, 2024. The entry does not reveal the platform, because the launch covered the Claude API, Amazon Bedrock, and Vertex AI together.

*"Checked token counts per key in the Console."* This points to the Usage and Cost tabs of the Developer Console, which appeared on June 27, 2024, with usage and billing broken down by dollar amount, token count, and API key.

*"Turned on the prompt caching beta."* Prompt caching, which reuses cached prompts for up to 90 percent lower cost and up to 80 percent lower latency, entered beta in the Claude API on August 14, 2024. The word "beta" suggests the entry predates December 17, 2024, when the feature became usable without a beta header.

*"Dropped the long-output header."* The header is most likely `anthropic-beta: max-tokens-3-5-sonnet-2024-07-15`, which Claude Sonnet 3.5 needed for outputs up to 8,192 tokens from July 15, 2024. Removing it while keeping that output length became possible on August 19, 2024, when the feature left beta.